Exporting a DevExpress report to PDF, XLSX, DOCX or another format is one of the tasks that a Claude marketplace plugin says it covers. The same listing claims coverage of creating reports at runtime, integrating viewers and designers into web and desktop applications, making safe `*.Designer.cs` edits, storing reports, and customizing them. All of these areas belong to the stated scope of the Dx Reporting plugin for DevExpress XtraReports.